A university's course-registration system runs on Java and uses Claude to answer scheduling questions. Its build file pins an old Anthropic dependency, and the team wants Claude requests shown in monitoring.

OpenTelemetry tracing gives them a span, a record of one operation, for each request. To set it up, add the Anthropic Java SDK or update it to at least version 3.27.0. In Gradle:

```kotlin
implementation("com.anthropic:anthropic-java:3.27.0")
```

In Maven:

```xml
<dependency>
    <groupId>com.anthropic</groupId>
    <artifactId>anthropic-java</artifactId>
    <version>3.27.0</version>
</dependency>
```

An application that doesn't use the OpenTelemetry SDK yet needs two further dependencies, `io.opentelemetry:opentelemetry-sdk` and `io.opentelemetry:opentelemetry-exporter-logging`, each at the latest version on Maven Central. Together they supply the OpenTelemetry SDK with a console exporter that prints spans. The team then registers a tracer provider, the object that creates spans, ahead of the first call to trace.